**Claude keeps telling me "Please try again. You may need to reconnect with your Google Drive account." How do I actually reconnect?**

Disconnect the connector first, and Claude will send you through Google's sign-in again:

1. Find your Google connector in Claude and click it to view its details.
2. Click the "Disconnect" button.
3. Click "Disconnect" again in the confirmation message.
4. Use a Google Workspace feature in a chat, and you'll be redirected to Google to re-authenticate.

If the problem continues, remove the link from Google's side. Go to myaccount.google.com/connections, search for the Claude connection, click into its settings, and choose "Delete all connections."